**Making sure every transcript gets read**

For a synthesis that covers all interviews and doesn't rely on memory, let the files supply the context. Drag the participant roster, the discussion guide and the raw transcripts into one folder on your computer, such as Research / Onboarding-Study-Q2, then grant Claude access to it in the Claude desktop app. Claude Cowork reads its input there and saves the themed findings doc to the same place. This step is called setting your working folder.